**2607:6bc0::/48**

The range `2607:6bc0::/48` was Anthropic's IPv6 address range at the time of the Claude Cookbook's Retrieval Augmented Generation guide, published July 2, 2024. It appears in that guide's evaluation output, where the generated answer and the reference answer gave exactly the same value and the judge marked the answer correct. The value reflects that date.